"It loads without errors, but does it change anything?" Tomasz, a technical writer, built a Claude Code plugin, a shareable directory of skills, to steer Claude toward his company's writing style. His only check so far has been typing a few prompts and reading the answers, which tells him little about consistency.

The `claude plugin eval` command in Claude Code is made for this question. A plugin that loads cleanly can still fail to steer Claude the way its author intends. Tomasz writes eval cases, which are test cases for his plugin, and then runs the command in his shell:

```bash
claude plugin eval
```

Claude Code runs the cases with the plugin and without it, then scores the difference. That comparison shows Tomasz how reliably the plugin guides Claude's behavior, which a successful load alone can't tell him.